Zero gap was the goal. A laundry-pickup app's developer wanted a fresh Anthropic service account created before the old one went away, so she forced a replacement of its `anthropic_service_account` resource with `create_before_destroy` set. Creating the new account failed.

The cause is the order of operations. With `create_before_destroy`, Terraform makes the new account first and archives the old one afterward. For that moment both are unarchived, and two service accounts that aren't archived can't share a name.

The fix in the Anthropic Terraform provider is to change `name` in the same apply that replaces the account:

```hcl
resource "anthropic_service_account" "dispatch" {
  name = "pickup-dispatch-2" # was "pickup-dispatch"
  # other arguments unchanged
}
```

This resource also has `deletion_protection`, on by default, which must be turned off in an earlier apply for a forced replacement to succeed.